**Environment variables a Claude Code mod can't change**

A Claude Code mod changes an environment variable with `$.env.set`, but Claude Code's built-in guard refuses changes to some variables. In that case the call throws, and the thrown error is where the guard's explanation shows up. The remedy is to delete the offending `$.env.set` call. You can identify this refusal by the error text, which contains `is not for plugins outside policy to change`.